**Q: Checking my notes on the Zoom Mail API: fetching one email thread and deleting it both go to the thread's ID path, only with different verbs. Have I got that right?**

That is correct. A single thread is addressed at `/emails/mailboxes/{email}/threads/{threadId}`, per the Zoom Mail API reference in the Zoom plugin's rest-api skill (anthropics/knowledge-work-plugins).

```
GET    /emails/mailboxes/{email}/threads/{threadId}   # get_email_thread
DELETE /emails/mailboxes/{email}/threads/{threadId}   # delete_email_thread
```

`GET` retrieves the specified email thread under the operation ID `get_email_thread`, while `DELETE` deletes an existing thread under `delete_email_thread`. Moving a thread to the TRASH folder is a different operation, `trash_email_thread`, which uses `POST` on a `/trash` subpath. The base URL for these requests is `https://api.zoom.us/v2`, and exact scopes should be confirmed on each Zoom API Hub operation page.